**Four mistaken beliefs about updating a Claude Managed Agents agent**

In Claude Managed Agents, an agent is the stored configuration (model, system prompt, tools, MCP servers, skills) that sessions run against, and `POST /v1/agents/{id}` updates it. Developers new to the endpoint often carry these assumptions over from other APIs.

*"An update edits the agent in place."* An update that changes something adds a version instead. Versions are integers that begin at 1 and rise by one with each change. The history only grows, and once a version exists nobody can alter it, so a typo in version 2 is corrected by producing version 3.

*"Every update call raises the version number."* Only effective changes do. A request that leaves the agent exactly as it was creates nothing and responds with the current version. Counting update calls is therefore no way to work out the number, and the `version` in the response is the value to read.

*"Sessions should be drained before the agent is touched."* Sessions already running on the old version are not broken by an update. A team can revise a prompt in the middle of the day while long tasks are still in progress.

*"Sending one tool adds it to the list."* The array fields `tools`, `mcp_servers` and `skills` are replaced wholesale. Suppose an agent has three tools and an update supplies a `tools` array holding only a fourth. The new version has one tool. To end up with four, read the agent, append the new entry to the existing three, and send the complete array. An update that has no business with tools should leave the `tools` field out, which keeps the stored list intact.